**Edited the networking part of `compose.config.yaml`, restarted, and my self-hosted Claude Managed Agents server never came back healthy. The restart itself printed no error. Where do I look first?**

On Docker Compose the restart succeeds even if the server can't start, so check the status separately and look for `healthy`:

```bash
docker compose ps cma-server
```

If you touched egress gateway or MCP settings, two mistakes stop startup. One is having any other egress setting, for example `egress.allowed_hostnames` or `egress.swap_header_names`, without `egress.gateway_enabled: true`. Enable the gateway or remove those settings.

The other is listing one host both ways in `mcp.allowed_hostnames`: alone and as `host:port`. Keep the bare host, which allows every port, or keep one `host:port` entry per port.